A small-business owner wants an application form opened at its third page, and he needs to know where the fillable boxes sit so a signature lands in the right spot. In the view-pdf skill of Anthropic's pdf-viewer plugin, the `display_pdf` tool does both. It takes `url`, a local file path or HTTPS URL; an optional `page`, the initial page, which defaults to 1; and `elicit_form_inputs`, which when `true` prompts the user to fill form fields before the document is displayed. For him, Claude would set `page` to 3. The tool returns a `viewUUID`, the identifier that later `interact` calls use. If the PDF has fillable fields, it also returns `formFields`, listing each field's name, type, page and bounding box. The skill says to use those coordinates for signature placement.